**Project ID goes in the data controls URL, right?**

No, the URL takes the project number. In the Claude API beta endpoint `GET /v1/organizations/providers/google/projects/{project_number}/data_controls`, the `project_number` path parameter is a string holding the Google Cloud project's number. The project ID is a different identifier and does not belong there. For a project numbered `123456789012`, the request looks like this:

```
GET /v1/organizations/providers/google/projects/123456789012/data_controls
anthropic-beta: google-managed-data-controls-2026-09-01
```

The response describes that project's encryption keys and storage buckets for Claude on Google Cloud's Agent Platform. Your organization must have proved ownership of the project.